Daily Retail Cockpit, Stockout Radar and Financial Health diagnostics are ready-to-use workflows available to people who work with their Bling ERP account from Claude. They are among the pre-built business skills that come with Bling MCP, the Model Context Protocol connector for Bling listed as a plugin in the Claude marketplace.